# Review comments on a Claude Tag Datadog setup plan

An admin drafted this plan for an organization whose Datadog account is on the US5 site:

```text
1. Have each engineer add Datadog as a personal claude.ai connector.
2. In Claude Tag, pick the "Datadog" entry, since we are in the US.
3. Skip the Datadog plugin.
4. Accept the default routes; they can't be changed.
```

**Line 1.** The plan mixes up two things. The Datadog connector in Claude Tag isn't a member's personal claude.ai connector, and it isn't an MCP server either. It calls Datadog's HTTP API with a credential that belongs to Claude.

**Line 2.** Being in the US doesn't settle the entry, because there are four US entries. Plain **Datadog** means US1, Datadog's default site, at `api.datadoghq.com`. The others are **Datadog (US3)** at `api.us3.datadoghq.com`, **Datadog (US5)** at `api.us5.datadoghq.com`, and **Datadog (US1-FED)** at `api.ddog-gov.com`. A Datadog key works only against its own site, so this account needs **Datadog (US5)**.

**Line 3.** Keep the plugin. The Datadog plugin from Anthropic's plugin marketplace is what lets Claude know how to call the API. Leave its box selected if the connect form offers it, or add it on the **Skills and plugins** tab.

**Line 4.** The routes are editable. The connector starts with path prefixes for Datadog's read and query routes, and an admin can narrow it, to `GET` only for example, or allow another route. Open **Organization settings > Claude Tag > Claude's connectors**, click the Datadog connector, find the credential's row in the **Access from** table, open its menu, and click **Edit**.